Quantified improvements in migration speed and code efficiency are what Anthropic says accompany a set of real examples in which Claude Code takes on complex financial datasets and system architectures. Those examples are the live demonstrations in Anthropic's on-demand webinar "Claude Code in Financial Services: From Analyzing Data to Modernizing Legacy Systems."